A developer at a home-insurance company is adding shared browsing to the claims portal so that support agents and customers can look at the same web page together. Her team lead asks for one more thing: during a session, it should be possible to circle a confusing field or mark a line of text on the page. She wants to know where in her integration that ability gets switched on.

The partner-built Zoom plugin, kept in the GitHub repository anthropics/knowledge-work-plugins, covers this in the Annotation Tools example of its cobrowse-sdk skill. The example says to enable annotation settings during initialization of the Cobrowse SDK, the step in which her code sets up the SDK. Enabling those settings is what allows drawing and highlighting. The example contains no code and names no individual settings; it points to the official Features and API documentation, which is where she should look next.